**The `owner/repo` shorthand and other git hosts in Claude Code**

The `owner/repo` shorthand accepted by `/plugin marketplace add` in Claude Code always means github.com. It therefore can't reach a plugin marketplace on GitLab, Bitbucket, GitHub Enterprise Server or any other git host. Those marketplaces are added with the repository's full URL:

```text
/plugin marketplace add https://gitlab.example.com/team/plugins.git
```

Users need `git` and access to that host from their machine.